**My Zoom Team Chat bot waits for an LLM before answering the webhook, and requests keep timing out. How long does Zoom wait, and how should I restructure this?**

Zoom expects a 200 response within 3 seconds, according to the Team Chat webhook guide in the partner-built Zoom plugin for Claude. The guide warns that awaiting a slow LLM call before responding blocks the response and may time out. Its recommended order is to verify the signature, respond immediately, and then process the event asynchronously:

```javascript
app.post('/webhook', (req, res) => {
  verifyZoomWebhookSignature(req);
  
  // Respond immediately
  res.status(200).json({ success: true });
  
  // Process asynchronously
  processWebhookAsync(req.body);
});
```

Here `verifyZoomWebhookSignature` is the signature check, and `processWebhookAsync` stands for the slower work that runs after Zoom has its response.